**Using Claude Tag in a sales channel**

Claude Tag handles some CRM requests in a team's sales channel as well as answering questions in an individual account's channel. Three requests belong in the sales channel: a pipeline digest posted on a schedule, a query about which deals are stuck, and a brief before a call. The sales channel needs the same CRM connection that the account's channel has. Requests are addressed to @Claude.